**House style for a shared library of Claude prompts: XML conventions**

These conventions suit a team that maintains many prompts for current Claude models (Claude 4.6 and later models and Claude Haiku 4.5 among them). XML tags help Claude parse a complex prompt without ambiguity, most of all when instructions, context, examples and variable inputs are combined.

**1. One tag per type of content.** Directions belong in `<instructions>`, background in `<context>`, and changing material in `<input>`. The separation reduces misinterpretation.

**2. Descriptive names, used consistently.** A name that describes its content is chosen once and reused across prompts. If one prompt says `<context>`, the others use that name too.

**3. Examples are marked as examples.** A sample goes in `<example>` tags and several go together in `<examples>` tags, which lets Claude tell them from instructions. Contributors pick samples that mirror the real use case closely, include edge cases, and vary enough to avoid unintended patterns.

**4. Hierarchy is nested.** Files sit inside a `<documents>` wrapper, each in its own `<document index="n">`.

**5. Content and metadata stay apart.** Within a `<document>`, the name of the file goes in `<source>`, the text in `<document_content>`, and other metadata in further subtags.

Rules 4 and 5 produce this template, in which double-brace placeholders stand for the variable text and the request is written beneath the files:

```xml
<documents>
  <document index="1">
    <source>annual_report_2023.pdf</source>
    <document_content>{{ANNUAL_REPORT}}</document_content>
  </document>
  <document index="2">
    <source>competitor_analysis_q2.xlsx</source>
    <document_content>{{COMPETITOR_ANALYSIS}}</document_content>
  </document>
</documents>

Analyze the annual report and competitor analysis. Identify strategic advantages and recommend Q3 focus areas.
```